Usage credit options are part of seat-based Claude Enterprise plans, the older plans with Standard and Premium seats and per-seat usage limits. These options stay in place, unchanged, until the organization migrates to the current usage-based billing model. The seat-based model itself cannot be continued past the next contract renewal. The Claude Help Center article "Manage usage credits for Team and seat-based Enterprise plans" describes how the credits work.